A student making her first contribution to anthropics/anthropic-sdk-rust ran the standard Rust formatter, yet a reviewer still asked her to merge imports, move a file and tidy an inline JSON value.

The repository's CLAUDE.md style notes explain each request. The Anthropic SDK for Rust uses one `use` statement for each crate, in examples too. `./scripts/format` combines them in code, and a plain `cargo fmt` does not, which is why her imports stayed split. A module with child modules is `foo/mod.rs`, not `foo.rs` beside `foo/`. The `json!` macro is laid out like JSON, and rustfmt leaves it alone, so she formats it by hand:

```rust
json!({ "a": 1 })
```

It stays on one line if it fits, and otherwise takes one key a line.